**Worked example: a morning inbox with Claude for Outlook**

Claude for Outlook is the Claude add-in for the Outlook inbox and calendar. It is one of four Claude add-ins for Microsoft 365, and when it became generally available, Anthropic noted that all four had reached general availability. The example below follows an imagined project manager, Dana, through the three mail tasks Anthropic describes for it.

Dana opens Outlook and finds a backlog of messages she hasn't read. She asks Claude to triage the unread mail, which is the first of the three tasks.

One item is a long thread among several colleagues about a schedule. Dana asks for a summary, the second task, and reads it before going back through the individual messages.

The thread needs an answer, so Dana asks Claude to draft a reply, the third task. She earlier chose to let Claude learn her voice, so the draft can be written the way she writes. That behavior is conditional: drafting in a user's voice depends on the user allowing Claude to learn it.

When the draft is ready, it has not gone to anyone. Replies drafted by Claude for Outlook stay unsent in Outlook's compose pane, so Dana finds the text waiting there.